**Minutes: architecture review of the log-analysis agent**

*Agenda item: adopting Claude API context editing (beta, header `context-management-2025-06-27`) for an agent that accumulates large tool outputs and uses prompt caching.*

**Storage.** Mateo asked whether the session database needs a second, trimmed transcript. It does not. The API applies its edits before Claude sees the prompt, and the agent goes on saving and submitting the complete, unaltered history.

**Cache impact.** Ines pointed out that the effect differs between the two server-side strategies. Tool result clearing (`clear_tool_uses_20250919`), which removes the oldest tool results, invalidates cached prompt prefixes when it removes something. Thinking block clearing (`clear_thinking_20251015`) leaves the cache intact while thinking blocks are kept and invalidates it at the clearing point when they are dropped.

**Cost.** The group went through one clearing event for tool results. It brings a cache write charge, and this recurs on every clearing. Requests after it can reuse the freshly cached prefix. A clearing that frees only a few tokens therefore gives little in return for the invalidation.

**Controls available for tool result clearing:**

- `trigger` sets the threshold that starts clearing once exceeded.
- `keep` sets how many tool uses remain afterward.
- `clear_at_least` is optional and sets a floor on the tokens removed.
- `exclude_tools` lists tools left out of clearing.

**Decisions.**

1. Adopt tool result clearing with no change to the storage schema.
2. Set `clear_at_least` so that each invalidation is paid for by a meaningful reduction, starting from `{"type": "input_tokens", "value": 5000}`.
3. Ines will propose `trigger` and `keep` values at the next review.